To authenticate a request that adds a User to an RBAC Group, the Claude API reference example passes the API key as a bearer token. The key is read from the variable `$ANTHROPIC_API_KEY` and placed after the word `Bearer`, which gives the header `Authorization: Bearer $ANTHROPIC_API_KEY`. The request in question goes to Add RBAC Group Member, a beta endpoint that is limited to Claude Enterprise organizations.